Session logs for a firmware team's coding agent show something new: once a patch is written, a second agent appears, reads the patch and comments on it. Nobody asked for a reviewer. The team recently replaced Claude Fable 5.1 with Claude Fable 5.2 and runs effort, the setting for how much the model thinks and spends, at `max`.

This matches what Anthropic observed. In an agentic coding product at higher effort levels such as `xhigh` and `max`, Claude Fable 5.2 started subagents (helper agents launched through a tool) to review its own work. Claude Fable 5.1 did not do so on the same tasks.

Because subagents can make up a large part of a session's cost, the team should check which model those reviewers use by default. Rewriting the subagent tool's description is warranted only if Claude Fable 5.2 starts more subagents than the tasks need.